Imagine a Console Admin API key ends up in a public repository, and someone uses it to call the Claude Admin API's invite endpoint, `POST /v1/organizations/invites`, with their own account and the admin role. The team then deletes the key, yet the newcomer is still there, because key deletion doesn't remove them. This chain of events is possible only when an organization lets API keys perform sensitive actions, through the Claude Console Security setting **Allow API keys to perform sensitive actions**.